**Matching each stage of a Zoom meeting to its webhook event**

Every stage from creation to deletion has a webhook event in the partner-built Zoom plugin's meeting-lifecycle example. A newly created meeting produces `meeting.created`. A change to the meeting's details produces `meeting.updated`. The beginning of the meeting corresponds to `meeting.started` and its finish to `meeting.ended`. Removing the meeting produces `meeting.deleted`. The example, found in the plugin's rest-api skill, lists these five under its heading Key Meeting Events.